`ZoomMtg.BreakoutRoom.closeBreakoutRooms` and `ZoomMtg.BreakoutRoom.broadcast` are two Zoom Web SDK methods described in the Breakout Rooms reference of the Zoom plugin for Claude. The first closes a meeting's breakout rooms, and its example passes only `success` and `error` callbacks. The second sends a broadcast message, with the text supplied in the `message` parameter.

```javascript
ZoomMtg.BreakoutRoom.closeBreakoutRooms({
  success: (response) => console.log('Rooms closed:', response),
  error: (error) => console.error('Error:', error)
});

ZoomMtg.BreakoutRoom.broadcast({
  message: 'Please return to the main room in 2 minutes',
  success: (response) => console.log('Broadcast sent:', response),
  error: (error) => console.error('Error:', error)
});
```